**Compliance feed says our agent memory store got archived. I assumed archived means totally frozen. Can anything still be removed from it?**

Yes, an archived store is only partly locked. The `platform_memory_store_archived` activity, a `PlatformMemoryStoreArchived` object from the Claude Compliance API's `GET /v1/compliance/activities`, records that an agent memory store was archived and names it in `memory_store_id` (for example `"memstore_01HX..."`). Once archived, the store rejects new memory writes, and it can't be attached to new sessions. Deletion and redaction are still allowed, for privacy scrubbing. Redaction here means scrubbing the stored content of a specific memory version while that version stays listed in the history.